**Q: I'm the admin doing our bucket swap in the Claude Console tomorrow. What exactly do I click inside each EFS workspace?**

Look at two settings before you save. A workspace on Enterprise Frontier Safeguards (EFS, in beta) can name your Amazon S3 bucket under **Sealed Safety Data storage** and also under **Safety Case and Transcript storage**. With the new bucket already created and connected, choose it under **Sealed Safety Data storage**. Next, check **Safety Case and Transcript storage**: if it's set to the old bucket, choose the new bucket there as well. Then save, and repeat for every workspace on the old bucket. Don't remove the old bucket from the workspace beforehand, because new Sealed Safety Data can then go to Anthropic-managed storage.